# Briefing: What the Vybit Notifications Plugin Does Beyond Sending

**Subject.** Vybit Notifications, a Claude marketplace plugin that links Claude to the Vybit notification platform. A "vybit" is a notification endpoint on that platform.

**Scope.** Creating vybits and triggering push notifications is only part of what the plugin offers. Its listing names four more capabilities:

1. Browsing public vybits and subscribing to them.
2. Managing access permissions.
3. Viewing notification logs.
4. Monitoring API usage.

**Public vybits and subscriptions.** Seven tools cover this area. Two of them have "public" in their names: `vybits_browse_public` and `vybit_get_public`. The other five are subscription tools: `subscription_create`, `subscriptions_list`, `subscription_get`, `subscription_update` and `subscription_delete`. The list tool uses the plural "subscriptions," while the other four use the singular.

**Remaining tools.** The tool list also contains three names built on "peep," namely `peeps_list`, `peep_get` and `peep_create`, along with `meter_get` and `get_current_time`. The listing gives these tools by name only and does not describe them one by one.